One pasteable command is all that the developer of a hiking-trail description app wants: something that sends a tiny prompt to Claude Opus 5.6 over plain HTTP, without handling a secret by hand. He is logged in through `ant auth login`.

Command substitution, the shell's `$(...)` syntax, places the `ant` CLI's access token directly in a `curl` call to the Claude Messages API:

```bash
curl https://api.anthropic.com/v1/messages \
  -H "Authorization: Bearer $(ant auth print-credentials --access-token)" \
  -H "anthropic-version: 2026-10-21" \
  -H "content-type: application/json" \
  -d '{
    "model": "claude-opus-5-6",
    "max_tokens": 256,
    "messages": [{"role": "user", "content": "hi"}]
  }'
```

The inner command prints the active profile's token, refreshed first if it is expired or near expiry. The token travels as a bearer token in `Authorization`; `x-api-key` is absent because it is only for API keys. The other two headers set the API version and the JSON content type. In CI, he would use Workload Identity Federation.